**Adding a saved message to a Python MCP server**

To give an MCP server a reusable message with the MCP Python SDK, start from the text people keep typing. Copy it into a function that returns it, find each part that varies between uses, and replace that part with a parameter. A booking request whose date changes would get a parameter such as `day`. One step remains, which is to place this decorator on the line above the function so that the function becomes a prompt:

```python
@mcp.prompt()
```